# Relative plugin paths in a Claude Code marketplace

A Claude Code plugin marketplace is defined by the file `.claude-plugin/marketplace.json`, which holds one entry per plugin. The simplest `source` for an entry is a relative path string naming a directory inside the marketplace.

The starting point for that path is the marketplace root, meaning the directory that contains `.claude-plugin/`. It is not the `.claude-plugin/` directory where the file sits. This entry therefore points at `<root>/plugins/formatter`:

```json
{ "name": "formatter", "source": "./plugins/formatter" }
```

Two rules limit how the path is written. Any path that includes `..` fails validation. On macOS and Linux, Claude Code refuses an entry path with a backslash at any point after the leading `./`, so use forward slashes.

When many plugins share a parent directory, `metadata.pluginRoot` shortens the entries. It names the directory under which bare names resolve, and a bare name is one directory name containing no `/`. Setting `"pluginRoot": "./plugins"` makes `"source": "formatter"` mean `./plugins/formatter`. The value of `metadata.pluginRoot` has to be a relative path inside the marketplace. Sources that already begin with `./` are unaffected by it, and a source such as `team-a/formatter` contains a `/`, so it isn't a bare name and keeps needing the `./` prefix.

Whether a relative path works at all depends on the marketplace source, a separate object that tells Claude Code where to fetch the marketplace file itself. Claude Code needs the marketplace's files to resolve the path, and it has them for the `github`, `git`, `file`, and `directory` types. A marketplace source of type `settings` rejects relative paths outright.